**Choosing which plugin servers staff can connect to**

Marta runs IT for an architecture firm that uses Claude Desktop on 3P (third-party). Staff install plugins from the firm's marketplace and add their own, and some plugins bring remote MCP servers, declared in the plugin's `.mcp.json` file and shown in the app as connectors. Her current method is a wiki page asking people to stick to approved ones.

Claude Desktop on 3P has two administrator settings for this job: `allowedPluginMcpServers` and `deniedPluginMcpServers`. Marta sets either list to choose which plugin-provided servers sessions connect to, and users can't sign in to a server that the lists keep out.

The lists match only each server's own `url`, and an entry with no path covers the whole host. Blocking a server stops new sessions from connecting to it but doesn't revoke sign-ins that users already made.